**Q: I set `forceLoginMethod` to `"console"` in our Claude Code settings. That kills the keyless Console sign-in, doesn't it?**

Not completely. With only `forceLoginMethod` set to `"console"`, a developer whose terminal sign-in fails can retry from the error screen and pick the keyless option, the one that creates no API key. The setting that removes that option from the login screen is `forceLoginOrgUUID`. When any settings file sets it, Claude Code stops offering the keyless Console sign-in in the sessions that the file applies to.

One path stays open even then. Developers can still use an Anthropic profile that they already have, or create a new one with `ant auth login`, after `forceLoginOrgUUID` is deployed.